**Q: Catching up on Claude Code 2.1.229. What got stricter around git commands and the sandbox?**

Two things tightened. Under `/commit-push-pr`, git and gh commands carrying dangerous flags stopped being auto-approved. The changelog names `--force`, `--amend` and `--no-verify` as examples, and its list ends in "etc.", so those three are not the whole set.

In the sandbox, Claude Code 2.1.229 changed how IPv6 literals appear in network domain lists. They are bracketed, as in `[::1]:443`. Ambiguous spellings are enforced fail-closed, and the `/doctor` command flags them.